**`max_tokens: 0` in the Claude Messages API**

`max_tokens` normally sets how many tokens Claude may generate, and its minimum value of `0` has a specific use. A `POST /v1/messages` request with `max_tokens` set to `0` populates the prompt cache and generates no response. The relevant field of the request body looks like this:

```json
{"max_tokens": 0}
```